# `allowManagedPermissionRulesOnly` under a merged policy

`allowManagedPermissionRulesOnly` is one of two Claude Code policy keys that weaken `blockReadsOutsideWorkingDirectories`, the read limit for Code sessions in Claude Desktop on third-party (3P). The effect appears when `parentSettingsBehavior` is set to `"merge"`, which layers Claude Desktop's policy values under the Claude Code policy. In that setup the key removes the session's read access to its plugin and attachment folders, and skills that read their own files stop working. Leave it out of the Claude Code policy if the organization relies on the block.